**Getting a function's output back to Claude on Amazon Bedrock**

When Claude on Amazon Bedrock wants something like the current time from a tool, the application does the work. It reads which tool and arguments Claude asked for out of the `toolUse` content part, calls its own function (such as `get_current_datetime`), and then makes another request. That request has to contain the entire conversation so far, not just the function's output. The output itself travels in what is called a ToolResult message.